Halfway through trying a sample configuration, a data engineer reaches a placeholder that asks which organization she belongs to, and she doesn't have the identifier written down anywhere. The examples for the Anthropic Terraform provider, in the anthropics/terraform-provider-anthropic repository, take this value as the `organization_id` variable, set through the `TF_VAR_organization_id` environment variable. The command `ant auth status` shows the organization ID.

She runs that command, copies the ID it shows, and puts it in place of the placeholder:

```bash
ant auth status
export TF_VAR_organization_id="<organization ID>"
terraform init
terraform apply
```

The last two commands run inside the example's directory, such as `examples/managed-agents/quickstart`. The `bedrock` example is the case where this lookup isn't used, because it takes `aws_account_id`, `aws_region`, and `agent_role_arn` instead of `organization_id`.